`iss` and `aud` are two Microsoft Entra token claims that Claude API Workload Identity Federation compares exactly. `iss` has to equal the `issuer_url` of the federation issuer registered with Anthropic, which for v2.0 tokens is `https://login.microsoftonline.com/<TENANT_ID>/v2.0`. `aud` has to equal the `audience` of the federation rule, which for v2.0 tokens is the client ID of the app registration representing the Claude API audience. Mismatches in either claim are among the most common Azure-side reasons an exchange fails.